# Time and position after a Compliance API rate limit

A client paging through results from Anthropic's Compliance API has two questions to settle when a request is refused: how long to pause, and where to resume. A refusal by the shared limit of 600 requests per minute arrives as HTTP 429 Too Many Requests, with `error.type` set to `rate_limit_error`.

**How long to pause.** Two headers on the 429 concern time, in different units. `anthropic-ratelimit-requests-reset` is an RFC 3339 timestamp for the moment the window resets and the full budget returns. `retry-after` is a count of seconds. Take a response dated 14:38:02 GMT whose reset is `2026-04-21T14:38:25Z`. Subtraction gives 23 seconds, yet the response says `retry-after: 25`. The value might include a small safety margin, so `retry-after` is the header to obey. When it is missing, which can happen if an intermediary strips it, use exponential backoff: 1 second first, doubling to a ceiling of 60 seconds.

**Where to resume.** The pagination cursor marks the client's position in a list. A refused request delivered no data, so that position has not changed. Retry with the cursor from the last successful page.

**Avoiding the pause.** After the API key authenticates, responses report `anthropic-ratelimit-requests-limit` (the per-minute budget) and `anthropic-ratelimit-requests-remaining` (what the current window has left) along with the reset time. A client that slows down as the remainder shrinks can throttle itself before any 429. Two kinds of request need care: responses from the Security posture endpoint, and from the remote (cloud) session list with `order_by=updated_at`, can report their own limit in these headers instead of the shared budget.

An integration whose workload needs more than 600 requests per minute should ask its Anthropic representative about a higher limit.